**No special matching rules for `wag`**

The `wag` type, used for the workload authorization grants beta in Claude Managed Agents, gets no separate treatment when another credential matches the same MCP server. It obeys the rules that govern all other MCP credentials. That holds in both situations: duplicates inside a single vault, and matches spread across several vaults that a session references.